**`plan/PLAN.md` and `plan/inventory.tsv`**

Inside the `example-run/` folder of the support-desk example in Anthropic's `anthropics/single-agent-loop-kit`, `plan/PLAN.md` is the plan that the audit wrote. It contains a verdict for each subagent, the eval and the worklist of changes. Next to it, `plan/inventory.tsv` has one row per subagent and records the evidence behind that subagent's verdict. Both files come from the 2026-10-08 run on the made-up Tamberwick Home support desk.